A plant controller reviewing a quote sees a material cost and wants to know where it came from, since nobody told the plugin which ERP field holds cost. In Claude for Manufacturing, when the ERP cost fields are not configured, `quote-build`, `supplier-quote-request` and `daily-production-report` follow a fixed order: standard cost first, then average cost, then last purchase price. Each figure is shown with the name of the field it came from, which gives the controller the trail to check.

One safeguard holds throughout. These skills never treat a field equal to the sell price as a cost. If a cost field simply mirrors the selling price, it is not used as the cost basis. The behavior comes from the degradation map in the onboarding skill's config profile.